Before a regional tournament, a youth soccer coach named Tobias is down to two hotels. He wants to weigh one against the other, see how guests rated them, and learn what attractions are close enough to fill a free afternoon. He isn't sure whether questions like these are what his hotel add-on in Claude is meant for.

They match the stated purpose of the Tripadvisor plugin for Claude. Its listing says the plugin should be invoked for user queries involving hotel research, comparison, rating checks, or gathering contextual data about a hotel's surroundings, with attractions and amenities given as examples. Tobias's side-by-side question is a comparison, his interest in guest scores is a rating check, and the free afternoon is a question about surroundings. The plugin's tools are `compare_hotels`, `hotel_details`, and `search_hotels`.